# Worked example: an admin reviews a plugin with a warning

Priya is an Owner of a Claude Enterprise organization that has skill and plugin scanning turned on. The feature checks third-party skills and plugins for malicious content at upload or edit. A member, Tomas, uploads two plugins.

**The results.** The first plugin passes: nothing concerning was found, so it installs with no extra message. The second gets a warn result, meaning Claude couldn't fully verify it and it may carry risk depending on its origin. It remains usable, but behind a caution banner that a user acknowledges before continuing. A warned item calls for careful review and should be used only when its origin is trusted.

**Finding the result.** Priya opens **Organization settings > Plugins & skills**, where the "Inventory" and "Requests" tabs show admins each item's scan result.

**Deciding.** Owners, Primary Owners, and roles with the **Libraries** permission set to "Can manage" can select "Allow anyway" on a warned or blocked item, where the option is shown. It appears in that settings page or in the Customize tab. Had the plugin been blocked, Tomas could not have overridden it merely because he uploaded it.

Priya knows that allowing a version removes the scan's banner for everyone with access to it. She reads the plugin and confirms that she trusts where it came from before she selects "Allow anyway."

**Later.** Tomas uploads an updated version. Priya's approval covered only the version she allowed, so the new one is scanned again. If she changes her mind about an approval, selecting "Revoke" undoes it.